**`"only"` versus `"except"`: filtering URL sources for Claude's web fetch tool**

Web fetch, a Claude API tool that retrieves pages and PDFs, fetches only URLs seen earlier in the conversation. The optional `url_sources` parameter narrows where they may have been seen. It works with `web_fetch_20250910`, `web_fetch_20260209`, `web_fetch_20260309` and `web_fetch_20260318`. All three keys default to `{"type": "all"}`.

| Key | Covers | Accepted types |
|---|---|---|
| `user_input` | user messages | `"all"`, `"none"` |
| `client_tool_results` | client-side tool results | `"all"`, `"none"`, `"only"`, `"except"` |
| `server_tool_results` | earlier web search or web fetch results | `"all"`, `"none"`, `"only"`, `"except"` |

The two filters differ when the toolset grows. A tool added to `tools` later counts as a source under `"except"` and does not under `"only"`.

An `"except"` filter suits one known tool. A `run_code` tool that executes Claude's code returns whatever the code prints, including URLs Claude wrote:

```json
{
  "type": "web_fetch_20260318",
  "name": "web_fetch",
  "url_sources": {
    "client_tool_results": {
      "type": "except",
      "tools": [{ "type": "tool_reference", "name": "run_code" }]
    }
  }
}
```

This excludes `run_code` alone. Remaining client tools can still return Claude's text, for instance in an error message that quotes it.

Both filters list tools as `tool_reference` objects, and every name must match an entry in the request's `tools` array, or the request fails with an error. The kind must match too: `client_tool_results` names client tools, while `server_tool_results` names the server tools `web_search` or `web_fetch`.